**Which Claude feature lets your own security server vet prompts, tool calls and uploads?**

Holding a prompt or a tool call until an outside server has ruled on it is the job of Inference hooks. The ruling comes from an AI security server picked by the organization, and it takes one of two forms: allow or deny. Prompts and tool calls make up the default scope. Uploaded files and their Microsoft Purview sensitivity labels, also called MIP labels, can be checked too, though that capability is in beta. Only Claude Enterprise organizations have access to the feature.